Upgrading comes before email configuration on self-hosted Claude Managed Agents. If your deployment has several servers, each of them has to be upgraded before you add the `mail` settings that point to your SMTP server. The reason is that email setup needs a release containing risk detection, the feature that sends alerts when its daily check finds new high-risk sessions and when it pauses an agent.